The standalone Claude Science desktop app has closed, and Claude Science is now part of Claude. Access to the app ended on December 16, 2026 for Pro, Max, Ultra and Team plans, and on January 8, 2027 for Enterprise plans. Admins who managed the app for a Team or Enterprise organization should know that saved work isn't deleted but doesn't move automatically. It has to be added to Claude at claude.ai/move-claude-science.